The response to `POST /v1/user_profiles/{id}/action_urls` in the Claude API carries a `type` of `"user_profile_action_url"`, the Verification Portal enrollment link in `url`, and the time the link stops working in `expires_at`.

```json
{
  "type": "user_profile_action_url",
  "url": "https://portal.anthropic.com/enroll?enrollment_token=...",
  "expires_at": "2026-03-15T11:00:00Z"
}
```

Use `url` exactly as returned. Its format can change, so don't parse it and don't assemble one yourself.